A developer whose team stays on an older Claude Code release hits `Raw mode is not supported` during install and assumes the old version leaves him stuck. Running the installer again gets past the error, because the script uses the latest release's `install` command even when asked to install an older version. On macOS or Linux:

```bash
curl -fsSL https://claude.ai/install.sh | bash
```

In Windows PowerShell:

```powershell
irm https://claude.ai/install.ps1 | iex
```

Afterwards, `claude --version` prints the version that the rerun installed. The rerun does not help when his organization's startup configuration waits for the server-managed settings fetch, such as with `forceRemoteSettingsRefresh`. There the security approval dialog still appears during install, and an install run from a pipe still fails.